**We run Atlantis on our infrastructure repo. I assume Claude Code's auto-fix comments come from a bot account, so they can't set anything off, right?**

That assumption is wrong. When auto-fix watches a pull request, Claude may reply to review comment threads while resolving them, and the replies are posted with your GitHub account. They show your username, with a label saying that they came from Claude Code.

Those replies can trigger comment-driven automation such as Atlantis, Terraform Cloud, or custom GitHub Actions that run on `issue_comment` events. Review the repository's automation before enabling auto-fix, and consider disabling it in repositories where a PR comment can deploy infrastructure or run privileged operations.